**The event switch in the Zoom plugin's webhook example**

The meeting-events example in the partner-built Zoom plugin (anthropics/knowledge-work-plugins) takes `event` and `payload` from the webhook body and converts `payload.object.id` to a string to get the meeting ID. It then switches on four event names and logs any other event as unhandled.

```javascript
const { event, payload } = req.body;
const meetingId = String(payload.object.id);

switch (event) {
  case 'meeting.started':
    await handleMeetingStarted(meetingId, payload);
    break;
  case 'meeting.ended':
    await handleMeetingEnded(meetingId, payload);
    break;
  case 'meeting.participant_joined':
    await handleParticipantJoined(meetingId, payload);
    break;
  case 'meeting.participant_left':
    await handleParticipantLeft(meetingId, payload);
    break;
  default:
    console.log(`Unhandled event: ${event}`);
}
```